Stockout risk in FBA inventory is something an Amazon seller can have Claude check, receiving restock or price options that depend on the seller's approval. The Amazon Selling Partner plugin, currently in beta on the Claude marketplace, words it as "Check your FBA inventory for stockout risk and get restock/price options (with your approval)". The slash command for this check is `/sp-stockout-check`.